**Q: My understanding is that an extra query in `siege` can't just say "see the ledger" or "as in round 3", because the worker won't have those files. Correct?**

Correct. In the `siege` skill of the math-proof Claude Code plugin, the judge sub-agent can write extra queries as `DIR/extra_q{k}.md` files in the run directory DIR during its draft and refine steps. The engine, meaning the worker that answers one, sees only that file followed by the problem statement. Each query therefore has to be self-contained and include inline whatever it builds on. The problem itself is the one thing the judge leaves out: it is told not to copy the problem into the query, which is already followed by the problem statement.